`defer_loading: true` and `strict: true` each have one incompatible partner among the Claude API's optional tool definition properties. A tool that sets `defer_loading: true`, which postpones loading until tool search returns it, can't also carry `cache_control`, the prompt-cache breakpoint. A user-defined tool that sets `strict: true`, which makes names and inputs follow its definition, can't list a code execution caller such as `"code_execution_20260120"` in `allowed_callers`. Outside those two exceptions the properties can be combined, as long as the tool type supports each one. This pair on a user-defined tool is not allowed:

```json
"strict": true,
"allowed_callers": ["code_execution_20260120"]
```